**Nightly headcount report for Claude Enterprise: what scope does the key need if it only reads?**

*Terse answer is fine.*

`read:org_audit` covers it. When Claude Enterprise (claude.ai) user management launched in beta in the Admin API on July 14, 2026, an Admin API key holding that scope could call every user-management `GET` endpoint. A scope is a permission attached to the key, and this grant was stated for `GET` requests, which suits a report that lists members or looks them up by email address. The header rule is separate from the scope: if the report also reads groups or custom roles, send `anthropic-beta: ce-user-management-2026-07-13` on those requests. Member and invite requests took no beta header.